A developer at a coworking-space operator is writing a mock server so that the team's add-on admin tool can be tested offline. She needs a complete checklist of routes to stub.

The tool talks to the Plugins API for Claude Enterprise organizations, which exposes 18 endpoints across five resources, all under `/v1/organizations/`:

| Resource | Endpoints | What they do |
| --- | --- | --- |
| Plugins | 5 | List, upload, look up, choose the served version, delete |
| Plugin versions | 4 | List history, upload, look up, download files |
| Installation settings | 3 | Read, set, remove |
| Shares | 1 | Read who a member shared their own plugin with |
| Plugin marketplaces | 5 | List, look up, set the default installation setting, validate a repository, validate an archive |

She needs no stubs for editing shares, which are read-only, or for creating, connecting or deleting marketplaces, which happens in claude.ai. The real endpoints require an Enterprise Admin API key.